Step six of the enterprise review checklist for Agent Skills is "Identify tools and commands the Skill instructs Claude to run." The reviewer lists all bash commands, file operations and tool references in the Skill before it is deployed. The step also asks for a judgment on combined risk: when one Skill uses file-read tools and network tools together, the reviewer considers the pairing as well as each tool alone.